`access: read_only` is the setting in Anthropic's claude-quickstarts docker-memory demo that attaches a memory store to a session for reading only, since the file tools refuse writes under that mount. The `memory_store_id` decides which memories a session gets: a different ID is a blank slate that sessions on the first store never see. The demo's README gives one store per end user as the pattern.